Each morning a newsletter writer has to summarize how markets moved around the world, name the shares that rose and fell the most, and sometimes explain what a popular fund is invested in. Collecting these items from separate websites takes up much of her time before publication.

With the Alpha Vantage MCP Server added to Claude from the Claude marketplace, these items come from one place. The server gives access to 200+ global market indices, which suits her overview of world markets. It lists the top gainers, the top losers and the most active tickers, which are the names she reports each day. For the fund explanations, it provides ETF profiles and sector allocations, meaning the breakdown of an exchange-traded fund across sectors of the economy.